New instructions have to wait while a Claude API turn that combines a server tool such as `web_fetch` with one of your client tools is still open. Say you want the final answer formatted as a table. Hold that request, let the turn finish, and then send it as a separate user message. The reason is a restriction on the reply to the client calls: that message is reserved entirely for `tool_result` blocks, one for each client `tool_use` block in the response.